**Q: No ⋯ menu on my Claude suggestion card in Slack. How do I mute it?**

A Claude Tag private suggestion, the card in a thread that only you can see, has no **⋯** menu when its channel has no Configure page. You can still mute it from elsewhere. Find a suggestion in another channel that does have the menu, open **⋯**, and select **Mute for a week**. That mute lasts 7 days and applies to you in every channel of your organization, so it covers the channel without a Configure page too. Your coworkers keep receiving their suggestions.